**Claude Sonnet 5.6 thinking blocks have one destination model**

Thinking blocks are the parts of a response that hold a model's reasoning. Those written by Claude Sonnet 5.6 carry over to exactly one other model, Claude Opus 5.6. In a request to any other model, the Claude API drops them. Claude Sonnet 5.5 is broader here, since its blocks carry over to several other models. Dropped blocks are still worth keeping: continue to send the full conversation history, and Claude Sonnet 5.6 can read its own blocks should the conversation return to it later.